Finding a credential and having a model enabled are separate matters on a self-hosted Claude Managed Agents server. A model that your account lacks surfaces as a `session.error` on the first turn that calls for it, even when the log showed that the credential was found. The credential is easier to confirm. Once you have edited the inference provider settings and restarted your servers, the server log should contain a line such as this one, shown for the `bedrock` provider:

```text
level=INFO msg="upstream credential resolved" provider=bedrock
```